**Four sets of rules around a resumption token**

Resumable Messages is a beta feature of Claude Platform, with the beta header `resumption-2026-10-08`. A response can end with a resumption token, and a resuming request sends that token to continue an unfinished turn. The supported models are `claude-fable-5-2`, `claude-mythos-5-2`, `claude-fable-5-1`, `claude-mythos-5-1`, `claude-fable-5`, `claude-mythos-5`, `claude-opus-5-6`, `claude-opus-5-5`, `claude-opus-5`, `claude-sonnet-5-6`, `claude-sonnet-5-5`, `claude-sonnet-5`, `claude-haiku-5-5` and `claude-opus-4-8`. The beta runs on the Claude API, Amazon Bedrock (not in AWS GovCloud, and on bedrock-runtime through InvokeModel only, not Converse), Claude Platform on AWS, Claude Models on Google Cloud (Anthropic managed or Google managed) and Microsoft Foundry.

*Requests and limits.* One set of rules defines which fields can change in a resuming request, how long a token lasts, how large it is, and which stops come with no token. A request that differs from what the token allows gets a 400 error with the code `resumption_request_changed`, and an expired token gets `resumption_token_unusable`.

*Responses and streams.* Response fields, stop reasons and stream events form a second set. A delta marked `replayed: true`, for example, can repeat output that the application already showed.

*Combinations.* Using Resumable Messages with the SDK, tools, message threads or the Message Batches API brings rules specific to each pairing. Message threads have their own `thread_` error codes.

*Refusals.* A refused turn can pass to a different model, which takes it over through fallback.

For a request that enables Resumable Messages, the feature's own troubleshooting steps replace the steps that other features give for the same stop.